# A Claude Desktop connector unavailable because of old OAuth syntax

A managed connector that is unavailable in Claude Desktop after October 7, 2026, 12:00 PM Pacific Time may have been rejected for how its scopes or OAuth setting are written. Scopes belong in a single string: `scope` (space-separated) replaces `scopes`, and `oauth.scope` replaces both `oauth.scopes` and a list-valued `oauth.scope`. A number or string is no longer valid for `oauth`, which takes `true` or an oauth object. The connector stays unavailable until the entry is rewritten. Release v1.40609.0 (2026-08-27) set these rules for entries of `managedMcpServers`.